**Replaying `queued_command` messages in the Claude Code SDK**

Developers using the SDK gained a way to receive `queued_command` attachment messages as replayed events in Claude Code 2.1.19. Getting them depends on one option, `replayUserMessages`, which has to be enabled. With that option on, the queued-command attachment messages were replayed through the SDK in the form of `SDKUserMessageReplay` events.